**Anatomy of a `user.tool_confirmation` event**

`user.tool_confirmation` answers a Claude Managed Agents (beta) tool call that is awaiting approval. Its `tool_use_id` holds the ID of the tool call event, and its `result` is either `"allow"` or `"deny"`. In the Python SDK, with `event_id` holding that ID, the approving form is:

```python
{
    "type": "user.tool_confirmation",
    "tool_use_id": event_id,
    "result": "allow",
}
```

Other SDKs spell the ID field differently: `toolUseId` in Java, `toolUseID` in PHP, and `ToolUseID` in C# and Go. The C# and Go SDKs also capitalize the second field as `Result`.